The progress bar in a wedding-planning app stalls just as the agent is about to contact a caterer. The developer suspects a dropped connection and starts adding retries.

Retries would not help if the Claude Managed Agents session is waiting for permission. When a tool call evaluates to `ask`, its event (`agent.tool_use`, `agent.mcp_tool_use` or `agent.custom_tool_use`) carries `evaluated_permission === 'ask'`. The session then goes idle until the client sends a `user.tool_confirmation` event that allows or denies the call.

Async tools behave differently: only that one call waits, and the idle might not come at all. The dependable signal is therefore the tool-use event itself. A TypeScript check:

```ts
const needsDecision =
  (event.type === 'agent.tool_use' ||
    event.type === 'agent.mcp_tool_use' ||
    event.type === 'agent.custom_tool_use') &&
  event.evaluated_permission === 'ask'
```

When it is true, the app prompts the planner and sends the confirmation.